The meta-ads-catalog-ads skill performs a review of Meta catalog ads that takes place before dynamic creative tests. It examines three things: feed health, item-set eligibility and product ID joins. The skill is among the twelve in Meta Ads Skills - Automations.app, a Claude marketplace plugin made by Automations.app.